A school's volunteer treasurer, Marcus, writes a little Python and has been pasting Claude's text tables into Excel by hand every month. He would rather receive a real workbook from one API call.

Anthropic's pre-built `xlsx` Skill fits. A Skill is a bundle of instructions, executable code and resources that Claude loads for a specific task. The Claude Cookbook Skills tutorial of October 14, 2025 gives this beta pattern for the Anthropic Python SDK:

```python
response = client.beta.messages.create(
    model="claude-sonnet-4-6",
    max_tokens=4096,
    container={
        "skills": [
            {"type": "anthropic", "skill_id": "xlsx", "version": "latest"}
        ]
    },
    tools=[{"type": "code_execution_20250825", "name": "code_execution"}],
    messages=[{"role": "user", "content": "Create an Excel file..."}],
    betas=["code-execution-2025-08-25", "files-api-2025-04-14", "skills-2025-10-02"]
)
```

Here `container` selects the Skill, `tools` supplies the required code execution tool, and `betas` switches on code execution, file downloads and Skills. Marcus replaces the placeholder prompt with his monthly income and expense figures.